A secure plan for handling API credentials over their lifetime can set out how they are stored in encrypted form, their expiration and rotation, how disconnect is handled and how revocation is verified. Users of the Claude marketplace plugin API Connections - Automations.app can have such a plan drafted by its `api-credential-lifecycle` skill.